Upstream IP validation is the check that the proxy of a Claude Platform MCP tunnel (research preview) applies to the address of your upstream MCP server. By default, only the RFC1918 private ranges pass: `10.0.0.0/8`, `172.16.0.0/12` and `192.168.0.0/16`. An upstream hostname that resolves elsewhere produces `IP validation failed: <ip> is not a private address` in the proxy log. For a legitimate address, add the narrowest covering CIDR to `upstream.allowed_ips`. That setting replaces the RFC1918 default, so also list the private ranges your other upstream servers use.